**Q: After my code creates each Zoom meeting, I assume it makes another API call to turn on webhook events for it. Is that how the Zoom plugin for Claude models it?**

No. In the Zoom plugin's "Meeting + Webhooks + OAuth Refresh Orchestration" guide, the two halves of webhook setup live in different places. The receiver, meaning the endpoint that accepts Zoom's events, is implemented in your application code. The Zoom event subscription itself is configured at the Marketplace app level. The guide tells you not to treat enabling a subscription as a runtime API step performed per request, with one exception: when Zoom exposes a product-specific admin API for that exact surface. Outside that case, keep subscription setup out of your meeting-creation path.